**Resumption tokens can keep coming: cap the turn yourself**

A resumption token in Resumable Messages continues a paused assistant turn, and the response to that continuation can pause again with a new token. Since this may happen many times, the recommended practice for this Claude API beta (header `resumption-2026-10-08`) is for the application to define its own limit for the turn. When the limit is reached, the application stops resuming, even if `stop_details.resumption` still has the type `available`. The limit matters for spending too, as the API bills each request that it serves, retries included.